The listing for No Cows, the Claude marketplace plugin for the no-cows board, carries a warning about its tools. Some of them post, publish, close, delete or change access, both on the no-cows board and in Forgejo. The same listing states that none of the tools moves money. For the tool-by-tool account it points to the README, where the section "What this server's tools can do" lists each one.